# Practice set: name the error

Predict the `error` value for each request to Claude Platform OAuth, a Beta Service whose behavior can change.

1. A refresh for a billing connection (one approved with `billing:attribution`) includes `scope=workspace:inference`.
2. A customer approves and signs out before your back end exchanges the authorization code.
3. A code exchange sends the wrong PKCE `code_verifier`.
4. A code exchange arrives after `billing:attribution` was removed from the app.
5. A customer whose connection has a refresh token approves again with the same scopes, and you exchange the code.
6. A revocation request carries both `token` and `connection_id`.
7. The app isn't set up for the request that it sent.

## Answers

1. `invalid_scope`. Such a refresh must not send `scope`. The value also appears when a scope isn't allowed for the app.
2. `invalid_grant`, the same value as for an expired or previously used code.
3. `invalid_grant`, and the mismatch uses up the code. A mismatched `redirect_uri` has the same effect.
4. `invalid_scope`, and this exchange uses up the code too.
5. `invalid_grant`. Refresh requests can also return this value.
6. `invalid_request`, in an HTTP 400 response with a JSON `error` and `error_description`, the form of most revocation refusals. The endpoint needs exactly one of `token`, `connection_id`, and `user_profile_id`. A malformed ID or a credential in the query string gives the same value. So does a user profile with too many connections for one request: some might have ended, so end the others by `connection_id`.
7. `unauthorized_client`. At the pushed authorization request (PAR) and token endpoints, no code is used up and no refresh token is revoked. At the revocation endpoint, contact Anthropic support, or your Anthropic account team if you have one.